**Reviewing a chart from Claude Tag**

Claude Tag delivers each data warehouse chart together with the query that generated it. Once the chart appears in the thread, open that query and look at two things: what it counted and what it excluded. If your team defines the metric another way, say so in a reply in the same thread. Claude Tag redraws the chart from a correction given there.